**We're short on time before launch. Which Managed Agents hardening steps does Anthropic itself treat as nice-to-have?**

Two measures in Anthropic's guide to securing Claude Managed Agents (beta) are marked optional.

The first is the organization IP allowlist, which limits the addresses your requests can come from. An organization admin sets it up. It suits teams on the first-party Claude API whose requests come from fixed public IP addresses they control, and addresses that are missed can be locked out.

The second is an offline review job. You run it yourself, on a schedule, and it reads the events of each session that went idle or terminated.

The remaining items, such as `limited` networking, tool permission policies, and a `budget` on sessions and deployments, don't carry the optional label.